Before adding Claude Code to a repository's GitHub workflows, confirm that you have admin access to that repository, since both ways of setting it up demand it. To have the authentication secret and workflow files handled for you, use the `/install-github-app` command in Claude Code, which is called quick setup. To install the app, create the secret, and copy in the workflow file by hand, follow manual setup. Each route ends with the Claude Code GitHub Action in place.